**Q: I'm new to the Go client. What can I actually do with session threads? I was looking for a way to create or delete one.**

You won't find either. The beta `client.Beta.Sessions.Threads` service in the Anthropic Go SDK (anthropic-sdk-go) has three methods, and none of them is `New`, `Update` or `Delete`.

- `Get(ctx, threadID, anthropic.BetaSessionThreadGetParams)` calls `GET /v1/sessions/{session_id}/threads/{thread_id}`.
- `List(ctx, sessionID, anthropic.BetaSessionThreadListParams)` calls `GET /v1/sessions/{session_id}/threads`.
- `Archive(ctx, threadID, anthropic.BetaSessionThreadArchiveParams)` calls `POST /v1/sessions/{session_id}/threads/{thread_id}/archive`.

Both `Get` and `Archive` return `*anthropic.BetaManagedAgentsSessionThread` and an error. `List` returns `*pagination.PageCursor[anthropic.BetaManagedAgentsSessionThread]` and an error. Watch which ID you pass, because both are plain strings: `List` expects the session ID, while the other two expect the thread ID.